**"Combine with human expertise" in Claude's GitHub integration**

"Combine with human expertise" is a best practice for the GitHub integration in the Claude apps, the feature that adds repository content so Claude can read your code and answer development questions. The practice asks you to treat Claude's analysis as a starting point for team discussion. It applies when you add repository content to a project, a workspace in Claude where a set of chats share the same background documents.